**When several settings name different Google Cloud projects**

An environment can hold conflicting project IDs: one in `GCLOUD_PROJECT`, another in `GOOGLE_CLOUD_PROJECT`, and a third inside the credential file referenced by `GOOGLE_APPLICATION_CREDENTIALS`. None of them redirects Claude Code's requests to Google Cloud's Agent Platform, formerly Vertex AI. If requests reach a project you didn't expect, check the variable that Claude Code follows despite those other values, which is `ANTHROPIC_VERTEX_PROJECT_ID`.